**Q: I'm on Claude Code 2.1.198. It says my workspace "has not been trusted" and names `.claude/settings.local.json`, which I wrote myself. The folder isn't even a git repo. Is this a version thing?**

Yes. Versions 2.1.196 through 2.1.199 treated your own `.claude/settings.local.json` as if a repository had supplied it whenever you started Claude Code outside a git repository or in your home directory. That produced the untrusted-workspace warning. Update to v2.1.200 or later.

One condition applies if you land on v2.1.207 or later. On those versions, updating alone doesn't clear the warning outside a git repository when you haven't trusted the folder. Run `claude` in the directory and accept the trust dialog as well.